**If I let the Helm chart create the MCP tunnel itself, which workspace does it end up in?**

It goes into whichever workspace your federation rule targets. With programmatic access and an empty `tunnel.id`, the setup component of Anthropic's chart for MCP tunnels on Claude Platform (research preview) creates the tunnel during install. The target is your organization's default workspace unless you set `api.wif.workspaceId`:

```yaml
api:
  wif:
    federationRuleId: "fdrl_..."
    organizationId: "00000000-0000-0000-0000-000000000000"
    workspaceId: "wrkspc_..."

tunnel:
  id: ""
```

For a non-default workspace, the rule's service account must be a member of it, since the Tunnels API authorizes against those memberships. Once the tunnel exists, the setup component writes its ID and domain into the `mcp-tunnel` Kubernetes Secret.